The hidden comment is the part of an older Security posture attestation in claude.ai that is easiest to lose by accident. An attestation records how an organization stands on a security control, and its comment is a saved written answer. If the attestation predates data-handling settings that block comments, such as those of a HIPAA-ready Enterprise plan, a comment might still be stored out of view. Clearing the attestation deletes it. Attesting again can also delete it, unless the save is refused. An organization that might need that text should speak to its Anthropic account team first.